After three months of use, a birdwatching-club assistant has one sightings file that keeps swelling. Each time the assistant opens it, the whole thing lands in the conversation and crowds out the member's actual question.

The assistant uses the Claude memory tool, a client-side tool: Claude asks for operations on files under `/memories`, and the club's application carries them out. Since the application does the work, size control is its responsibility.

Two limits apply here. The first is on storage: the handler should track the size of each memory file and cap how large a file can grow. The second, worth considering, is on reading: the handler can cap the number of characters that the `view` command returns. A shortened reply does not hide the remainder, because Claude can page through the rest of the file with `view_range`.